Friday afternoon was set aside for reading every file of a coworking space's room-booking assistant, highlighter in hand, looking for instructions left over from older Claude models. The developer also suspects that the code building each API request has outdated settings, but he isn't sure which.

Claude Code can do that reading for him with a single command. The Claude API skill ships with Claude Code and includes `prompt-audit`. He starts a `claude` session for the project and types the command:

```text
$ claude
> /claude-api prompt-audit
```

The command examines two things: the project's prompts and its request code. It reports whatever was written for a different model, so both of his worries are covered in one pass. It then proposes its edits as a diff for him to review. The audit is worth running against the model in use now and again whenever the model changes.